# Turning on Claude's doc, deck, and design tools early on Enterprise

An Enterprise organization that wants to make docs, decks, or designs in Claude before October 15, 2026 needs an owner to act. The owner opens claude.ai/admin-settings/artifacts, which is Organization settings > Artifacts, and turns on Claude Docs, Claude Slides, and Claude Design. October 15, 2026 is the day these become on by default for Enterprise. Beyond Enterprise, the same three features are offered on the Free, Pro, Max, Ultra, and Team plans.